Nine tool calls into planning a wedding seating chart, an agent on Claude Opus 5.6 fails with a `ValueError` from unparseable streamed tool input. Its developer hunts for a way to pull the conversation so far out of the failed object, hoping not to start from zero.

No such read exists. The Claude API's Python tool runner, `client.beta.messages.tool_runner(..., stream=True)` in the beta namespace, exposes no `params` read. The application must mirror the history itself, meaning it keeps its own message list during iteration, before anything goes wrong.

For each yielded stream, the app appends the message from `stream.get_final_message()` and checks its `stop_reason`. It stops on anything but `tool_use` or `pause_turn`. For a turn that continues, it appends `runner.generate_tool_call_response()` when that value is not `None`. After a `ValueError`, a new runner starts from this list, since a consumed runner cannot be iterated again.